A personal finance app gave its assistant a price lookup described in three words: "Gets stock info." The developer wants it called only for current share prices, with proper ticker symbols, and wonders what to improve first.

Start with the `description` field of the tool definition. On the Claude API, an extremely detailed description is the most important factor in tool performance. It should explain what the tool does, when it should and shouldn't be used, what each parameter means and how it affects behavior, and any important caveats or limitations. A strong version reads:

```json
{
  "name": "get_stock_price",
  "description": "Retrieves the current stock price for a given ticker symbol. The ticker symbol must be a valid symbol for a publicly traded company on a major US stock exchange like NYSE or NASDAQ. The tool will return the latest trade price in USD. It should be used when the user asks about the current or most recent price of a specific stock. It will not provide any other information about the stock or company.",
  "input_schema": {
    "type": "object",
    "properties": {
      "ticker": {
        "type": "string",
        "description": "The stock ticker symbol, e.g. AAPL for Apple Inc."
      }
    },
    "required": ["ticker"]
  }
}
```